The writer of a personal-finance newsletter saves images of fund trade notices and wants share counts and percentages as real numbers he can add up. Before writing any Python, he would like to see a worked example on similar material.

The Claude Cookbook's LlamaIndex multi-modal notebook (March 8, 2024) provides one. It loaded a sample image, `ark_email_sample.png`, and ran it through `MultiModalLLMCompletionProgram`, LlamaIndex's program for structured output from images, using `AnthropicMultiModal`, LlamaIndex's Anthropic class for image understanding. A Pydantic class fixed the type of each field:

```python
from pydantic import BaseModel

class TickerInfo(BaseModel):
    """List of ticker info."""
    direction: str
    ticker: str
    company: str
    shares_traded: int
    percent_of_total_etf: float

class TickerList(BaseModel):
    """List of stock tickers."""
    fund: str
    tickers: list[TickerInfo]
```

With a prompt that asked for just one fund, the run extracted fund ARKK and a Buy of TSLA (TESLA INC). `shares_traded` was the integer 93664 and `percent_of_total_etf` was the float 0.2453.